Someone who wants Claude to act on web pages while working in Claude Code, in Claude Cowork, or in the Chrome side panel is looking for Claude in Chrome, which is offered in all three of those places. Access depends on the subscription: the account needs one of the five paid plans, which are Pro, Max, Ultra, Team, and Enterprise. Browser-based AI carries risks, so reading "Use Claude in Chrome Safely" should come before first use.